**Why was this application declined?**

A customer support manager at a fintech company receives a complaint: an applicant was turned down last week and wants to know why. The manager also suspects that the rules changed around that time. The company runs these automated decisions in Taktile.

The Taktile connector for Claude, found in the Claude marketplace, addresses both questions. According to its listing, a user can "Find any decision, read its inputs and outcome, and compare versions."

The manager can therefore work in three steps from Claude. First, find the applicant's decision in Taktile. Second, read the inputs that went into it and the outcome it produced. Third, compare versions to see what differs between them. This fits the connector's stated purpose, which includes explaining automated decisions in Taktile as well as building and testing them.